`Plugin "<name>" not cached at <path>` is a line that Claude Code can show in the **Errors** tab of the `/plugin` panel, the interactive panel opened by typing `/plugin` inside a session. It reports that Claude Code found no usable copy of the named plugin. Clearing the plugin cache is one way to end up in this state. In Claude Code versions before v2.1.323, the same line could also appear for a plugin that was enabled only by a repository's settings and that the user had never installed.